Farid, the Claude admin at a publishing house, notices a freelance copyeditor giving `@Claude` a task in a Slack channel. The freelancer never connected a claude.ai account, so Farid assumes that something is misconfigured.

This is the default behavior of Claude Tag, the version that replaced the earlier Claude in Slack. Under the earlier app each user linked their own account. After the switch, someone who never linked one can hand Claude work in channels, where Claude Tag acts under a single team identity.

The decision now sits with Farid. Claude Tag's access restriction setting determines whether channel use stays open in this way or narrows to members of the organization. If he wants freelancers to keep handing Claude work, he leaves it open. To confine it to organization members, he changes that setting.